Ravi, a home baker, plans to delete his personal Claude account tonight. He has three artifacts he still uses, including a recipe scaler, and figures the links to them in his account data will be enough.

They won't be. Artifact links can't be opened after a Claude account is deleted or closed. The data export Anthropic emails when a personal account closes doesn't contain copies of artifacts either. Even if that export lists them as links, those links shouldn't be relied on to open.

Ravi needs to save all three before he deletes anything. While the account is active, he opens each artifact and exports or downloads it, if that's available. Such a copy may not include the artifact's saved data.